**Where a mod's attached content lands: user turn or system message**

The user's turn, rather than a system message, became the home for certain content attached by Claude Code mods on November 4, 2026. A mod author who expected such attachments to be sent as a system message sees different behavior on version 2.1.318, the release that made the change. The content affected is what a mod attaches at `prompt.submit`.